A telephony administrator at a hotel chain wants to automate firmware upgrades on Zoom phone hardware, hand devices to staff or shared spaces, and remove retired units. He needs the permission names. For Zoom Phone Appliance (ZPA) endpoints, the granular OAuth scopes reference in the Zoom plugin, a partner-built Claude plugin in Anthropic's knowledge-work-plugins repository, uses the `device` prefix. Upgrading ZPA firmware or app is `device:write:zpa_os_app`, getting ZPA version info is `device:read:list_zpa_versions`, and assigning a device to a user or common area is `device:write:zpa_device`. Deleting a ZPA device by vendor and MAC address is `device:delete:zpa_device`, and getting Zoom Phone Appliance settings by user ID is `device:read:user_setting`. None is listed bare. Each appears only with an `:admin` or `:master` suffix, as in `device:write:zpa_os_app:admin` and `device:write:zpa_os_app:master`.